While a procurement agent waits for a manager to approve a purchase order, the requester types "any update?" and the app's backend logs an HTTP 400.

This is expected behavior in Claude Managed Agents. The session is idle with `stop_reason: requires_action`, meaning a call is waiting on the client. In that state only settle events are accepted, meaning events that resolve pending work, so a `user.message` returns a 400. A session paused at its spending cap with `budget_reached` rejects a `user.message` the same way. The settle events are `user.tool_confirmation`, `user.tool_result`, `user.custom_tool_result` and `user.interrupt`.

For the purchase order, the backend should hold the requester's note, send the manager's approval or denial as `user.tool_confirmation`, and deliver the note afterward. Async tools change the first case: with them, a session waiting on the client usually accepts a `user.message`.